**Posting to Zoom chat as a bot**

To have messages or actions in Zoom Team Chat appear as a bot rather than as a user, an integration authenticates with client credentials and typically sends bot messages through `POST /v2/im/chat/messages`. That endpoint and that auth model are the ones that the Zoom plugin's team-chat skill, part of a partner-built plugin for Claude, assigns to the bot-level Zoom Chatbot API.